# Worked example: delivering Claude for M365 collector settings from a bootstrap endpoint

An organization runs Claude for M365, the Claude add-ins for Excel, PowerPoint, Word, and Outlook, against Amazon Bedrock. It operates an OpenTelemetry collector that requires a bearer token. `entra_sso=1` is set, and users sign in through the organization's own Entra app registration.

**Step 1: pick the keys.** Direct-provider deployments, on Bedrock, Google Cloud Vertex AI, Microsoft Foundry, or a gateway, have three keys:

- `otlp_endpoint` is the collector's HTTPS base URL. One trailing slash is stripped from it.
- `otlp_headers` holds optional authentication headers as `key1=value1,key2=value2`.
- `otlp_resource_attributes` holds optional attributes in the same format, which are added to the resource of every span and log record.

This organization needs the first two.

**Step 2: pick the channel.** Its sign-in setup qualifies for delivering the keys as ID token claims. The token rules that out for `otlp_headers`: other users can likely read extension attributes, so a credential stays out of the claims and goes through a bootstrap endpoint, a service whose JSON response supplies configuration to the add-in. The team sends both keys that way.

**Step 3: return the keys.** The endpoint includes them in its JSON body:

```json
{
  "otlp_endpoint": "https://otel-collector.example.com",
  "otlp_headers": "Authorization=Bearer <token>"
}
```

**Step 4: recover from a typo.** Suppose a later edit leaves a space after the host name, and the add-in refuses the address as an invalid URL. The team fixes the response. The corrected address takes effect when the add-in next loads, or at its next scheduled call to the endpoint, before the response expires. Had the address been set in the Claude admin console, as Claude Enterprise organizations do, the fix would apply the next time the add-in loads.